**Did Claude Code's installer fetch a binary for the wrong processor?**

Consider an ARM server on which `claude` prints `Illegal instruction` because an x86 binary was installed. To find out whether this is what happened, compare the machine's architecture with the binary that arrived. `$env:PROCESSOR_ARCHITECTURE` gives the answer in PowerShell, and `uname -m` does so on Linux and macOS. A disagreement between the two should be reported, with that output, in an issue at github.com/anthropics/claude-code/issues. Other install methods supply the same native binary and don't help. This cause of the Claude Code error is called an architecture mismatch.